A developer working on a trip-planning product wants her agent to split a request into flights, lodging and local events, each researched separately. She expects to have to predefine a specialist for every kind of subtask, and she worries about requests she can't foresee, such as ferry schedules.

With the `multiagent_20261001` type in Claude Managed Agents (beta), the agent isn't limited to helpers prepared in advance. On this type, the `subagents` setting is enabled by default, and its `inline_agents` option is enabled too. That option lets the agent delegate to agents it defines itself.

Each delegated piece runs in its own thread with a fresh context window, and only the subagent's report returns to the coordinator, the agent doing the delegating. If she later prefers only helpers she has listed, she can set `subagents.inline_agents` to `{"type": "disabled"}`.